**Q: The MCP server I'm testing returns `"resources": {}` in its capabilities. Empty braces, so I take it that it has no resource support and I shouldn't bother asking?**

The empty object means the opposite. In Model Context Protocol (MCP) version `2026-07-28`, a server that advertises `"resources": {}` in the `capabilities` object of its `server/discover` response supports the resources primitive. Resources are data sources that provide contextual information to AI applications, such as file contents, database records or API responses.

```json
"capabilities": {
  "tools": { "listChanged": true },
  "resources": {}
}
```

A server with that declaration can handle two methods: `resources/list`, which discovers the available resources, and `resources/read`, which retrieves one.